# Troubleshooting: A Log-Reading Agent Outgrows Claude's Context Window

**Symptom.** An agent on the Claude API investigates a bug by reading log files one at a time. Early requests are small, but later ones approach the size of Claude's context window, and the task is at risk of not finishing.

**Cause.** Every tool use by Claude leads to a new request, and every request carries all earlier tool calls and their results. Claude reads a log, decides whether it explains the bug and moves on, yet the log's full text is resent each time afterward. When the agent reaches the 20th log, the request holds 19 logs that Claude no longer needs.

**Fix.** Use context editing, a beta feature suited to long tasks that pile up tool results Claude is done with. Choose a token count or accept the default of 100,000. Once a request exceeds that count, the API swaps the oldest tool results for a short note stating that each one was removed. The most recent few results are left intact.

**Why programmatic tool calling is a weaker fit here.** With programmatic tool calling, Claude writes code that calls the tools, and it writes that code before any tool has run. The approach fits when a rule for the results can be stated in advance, such as "keep the 3 services that fail most." Log reading offers no such rule, because the contents of each log tell Claude which log to search next, so Claude has to read every result itself.